An ID that begins with `rvc_` identifies a compliance review case on the Claude API, meaning a record of messages that Anthropic flagged and sent to an organization for review. When the organization sends its conclusion through the beta Respond to Review Case endpoint, this ID goes in the URL rather than in the JSON body. It fills the string path parameter `case_id` in `POST /v1/compliance/review/cases/{case_id}/respond`.